Donor letters from a small animal shelter have always sounded gentle and affirming. The nonprofit's letter-drafting tool has just moved to Claude Opus 4.8 with its style prompt untouched, and the fundraising lead says that the drafts have become blunter.

A shift in long-form prose style can come with any new model. Claude Opus 4.8 leans toward writing that is direct and opinionated. It keeps validation-forward phrasing, the kind that leads by affirming the reader, to a minimum, and it uses emoji sparingly.

For a product that depends on a particular voice, the style prompts need a fresh evaluation against this new baseline. The developer can generate sample letters on Claude Opus 4.8, compare them with letters that the shelter liked, and then state in the prompt whichever qualities are missing, such as a warmer tone.